**Q: I expected every ID in the Compliance API's remote session list to be a UUID. What do they actually look like?**

In the example 200 response for List remote sessions (`GET /v1/compliance/apps/sessions/remote`), only `organization_uuid` is a plain UUID. The other identifiers start with a prefix showing their type:

| Field | Prefix | Example value |
|---|---|---|
| `id` (session) | `cse_` | `cse_01A0000000000000000000000` |
| `user.id` | `user_` | `user_01A0000000000000000000000` |
| `claude_project_id` | `claude_proj_` | `claude_proj_01Nm7PqRsTuVwXyZaBcDeFgH` |
| `scheduled_task_id` | `trig_` | `trig_01A0000000000000000000000` |
| `next_page` | `page_` | `page_AAE...` |

A UUID-only column would reject the prefixed values, so store those identifiers as strings. The `next_page` token is the exception: it is opaque, its format may change without notice, and it should not be parsed or kept long-term.